A client that creates Workspaces through the Claude API has two kinds of failure to handle. One kind is the set of general HTTP errors, which any method can return. The other is a list of codes that belong to the Create Workspace endpoint, `POST /v1/organizations/workspaces`, such as `external_key_changed` with status 409. To learn which of those specific codes came back, the client reads the response body at `error.details.error_code`.